**A conversation about checking geographic routing**

Priya and Tom maintain reports for a Claude Console organization on the legacy Usage and Cost API. (New integrations should use the Usage and Cost Analytics API, which is in beta.)

**Tom:** We set data residency controls on some requests. Can the usage report confirm where traffic was routed?

**Priya:** It can. `/v1/organizations/usage_report/messages` has a dimension called `inference_geo`, and verifying geographic routing across an organization is what it is useful for. Data residency is one of seven things the endpoint can filter on. The others are API key, workspace, model, service tier, context window, and speed, and results can be grouped by the same set.

**Tom:** I want to see geo and model together.

**Priya:** Then repeat `group_by[]`. This query string splits each day both ways:

```text
group_by[]=inference_geo&group_by[]=model&bucket_width=1d
```

With only `group_by[]=model&bucket_width=1d` you would get plain daily usage by model.

**Tom:** And if I only care about US traffic?

**Priya:** Filter with `inference_geos[]=us`. The filter name is plural, and it accepts `global`, `us`, or `not_available`.

**Tom:** Why would a geo be "not available"?

**Priya:** Because of model age. Models released before February 2026, meaning those prior to Claude Opus 4.6 and Claude Sonnet 4.6, don't support the `inference_geo` request parameter. Their usage comes back with `"not_available"` in that dimension.

**Tom:** So I could list what we still send to those older models.

**Priya:** Yes. Send `inference_geos[]=not_available` with `group_by[]=model`, and authenticate with the Admin API key in `x-api-key` as usual. A key scoped to one workspace won't work on this endpoint.